Two requests sit in Olumide's queue this morning. As an events coordinator, he needs a thank-you note for a speaker and a full project plan for a three-day conference. He isn't sure whether to adjust anything in the Claude app or leave it alone.

For the note, the defaults work well. Simple questions, basic information requests and general writing don't need extra effort or thinking, and lower effort stretches usage further. For the conference plan, he can raise the effort level (how thorough each response is), turn on thinking (reasoning before responding), or both, using the model menu next to the send button. These settings help most with mathematical calculations and proofs, competition-level coding challenges, comprehensive project planning, detailed document analysis and multi-step technical problems. His plan falls under comprehensive project planning.